A description as vague as "a new machine learning thing that helps users" cannot support a useful invention screen, and running one on it is judged worse than running none. For that reason Claude is instructed to hold off until the intake answers arrive. Where a formal invention disclosure form (IDF), from an IPMS or a template, already supplies the details, the fields are pulled from it and only the gaps are raised with the user. Both rules are set by the invention-intake skill of Anthropic's ip-legal plugin, in the claude-for-legal repository.